**`BetaComputerKeyInput` (Claude API, beta Messages)**

`BetaComputerKeyInput` is the input object of the `key` action in the Claude API's beta computer toolset. Its `text` field is a string holding the key or key-combination to press. Its `repeat` field is optional, accepts a number or null, and sets the number of times to repeat the key press. The default for `repeat` is 1, the minimum is 1 and the maximum is 100.

```json
{
  "text": "Tab",
  "repeat": 4
}
```